**Q: Memory stores go with Claude Managed Agents, so surely sending both the agents beta and the memory beta can't hurt?**

It does hurt: the request fails. Endpoint-specific beta headers that apply to the same endpoint can't always be combined. On the Claude API's memory store endpoints (`/v1/memory_stores` and sub-resources), `agent-memory-2026-07-22` replaces `managed-agents-2026-04-01`, and a request that carries both gets a `400` error. Send only this:

```http
anthropic-beta: agent-memory-2026-07-22
```

One platform differs. On Claude Managed Agents for Amazon Bedrock, memory store endpoints take `managed-agents-2026-04-01` instead. The choice is yours to make only in raw HTTP requests, because the SDK's `client.beta` namespace sends the correct header for each endpoint automatically.